**How to move one workload to US-only inference and watch what it costs**

These steps cover a summarization service on the first-party Claude API. They use data residency, the set of controls for where Claude Platform processes and stores data, and in particular inference geo, the geography where the model runs (`"us"` or `"global"`).

1. **Confirm the model.** In the Sonnet and Haiku lines, the choices are Claude Sonnet 5.6, Sonnet 5.5, Sonnet 5, Sonnet 4.6 and Haiku 5.5. No other Haiku model is listed. The same five are available on Claude Platform on AWS and Claude Models on Google Cloud (Anthropic managed).

2. **Set the geo for Messages API traffic.** Either add this field to the body of each `POST /v1/messages` call, or set a default for the workspace:

   ```json
   "inference_geo": "us"
   ```

3. **Set the geo for agents.** Claude Managed Agents works differently: pin `inference_geo` in the agent's model configuration. When a single session needs another value, pass the override as you create that session.

4. **List the agents that have no pin.** Each of them follows the workspace's default inference geo, so changing the default in step 2 moves their model requests too.

5. **Estimate the price.** On Claude 4.6 and later models, `"us"` costs 1.1x the standard rate for input tokens, output tokens, cache writes and cache reads. With Claude Haiku 5.5, the multiplier also applies to the higher prices for prompts over 100,000 tokens.

6. **Compare the estimate with actual spend.** The Usage and Cost Analytics API tracks usage and costs by inference geo, which shows how much of the bill belongs to `"us"` and how much to `"global"`.